**`!configure` in a DM with Claude (Claude Tag)**

`!configure` behaves differently in a direct message with Claude than it does in a channel. In a channel, this Claude Tag command links to that channel's Configure page on claude.ai. A DM has no per-channel settings, so sending

```text
@Claude !configure
```

there returns a link to the Claude Tag admin settings at https://claude.ai/admin-settings/claude-tag instead.